The region codes `us`, `eu`, `sg` and `global` in the Claude API's beta Google-managed project data controls correspond to the Google endpoint that a request is sent to. `us` covers the US multi-region endpoint and the regional endpoint of each location whose name begins with `us-`. `eu` covers the EU multi-region endpoint and the regional endpoint of each location beginning with `europe-`. `sg` is the `asia-southeast1` regional endpoint. `global` is the global endpoint, wherever Google serves the request. Anthropic may add regions.